Claude Fable 5.2 changes two tool rules compared with Claude Fable 5.1. For computer use, the earlier `computer_20251124` tool returns a 400 everywhere except Amazon Bedrock, and `computer_toolset_20260801` is the one to use. For the advisor tool, when Claude Fable 5.2 is the executor model, its advisor must be `claude-fable-5-2` or `claude-mythos-5-2`; no other model is accepted in that role.